**Where browser conversations with Claude are kept**

A conversation held with Claude in the browser ends up in the user's history when it takes place in the Claude in Chrome side panel. Work carried out in that panel is recorded in history as well. This behavior belongs to the new version of the side panel, which Anthropic announced as a Claude Cowork session.